**How to finish cutting off a compromised MCP tunnel in Claude Enterprise**

An MCP tunnel in Claude Enterprise routes requests from Anthropic to your MCP servers through a tunnel stack that you run in a cluster or on a host. After a compromise, an Owner (Owner or Primary Owner) archives the tunnel and the engineer saves the logs and stops the stack. The steps below come next.

1. **Remove the connectors.** An Owner opens **Organization settings > Connectors** (claude.ai/admin-settings/connectors) and removes every custom connector that points at the tunnel domain. If this tunnel's connectors are already gone, skip the step.

2. **Notify Anthropic.** Contact your Anthropic account team. If any setup token or connect token failed to revoke, include that failure in the report.

3. **Rotate OAuth credentials.** Go through each server that the tunnel routes to and rotate the OAuth tokens and secrets that it issued. An authorization server behind the tunnel counts as one of these servers.

4. **Read the logs.** Look for unrecognized activity in two places: the tunnel logs that the engineer saved, and the logs of your own MCP servers.

5. **Preserve evidence before deleting anything.** The tunnel's stored credentials are deleted next. If your security team needs evidence, first place one copy in encrypted offline storage, and keep that copy afterward. Everything else goes on the deletion list, including your own certificate authority (CA) if you deployed one and each other backup. Delete the backups of these credentials once no install uses the CA.

Steps 2 through 4 together make up the report and investigation of the incident.